**Q: Hi! I'm trying to picture how the bear, base and bull cases are set up when Claude uses the dcf-model skill. What gets assumed for each one, and how is it arranged?**

The dcf-model skill in Anthropic's financial-services repository has Claude create a separate assumption block for each scenario in its discounted cash flow (DCF) model: Bear, Base and Bull. Each block runs horizontally across the projection years and must have a section header, a column header row of years (FY1, FY2, etc.) and data rows. Eight assumptions appear: Revenue Growth %, EBIT Margin %, Tax Rate %, D&A % of Revenue, CapEx % of Revenue, NWC (net working capital) Change % of ΔRevenue, Terminal Growth Rate and WACC (weighted average cost of capital).